**How `/new-sdk-app` prepares before it builds**

The agent-sdk-dev plugin (Agent SDK Development) in Anthropic's claude-plugins-official GitHub repository includes a slash command, `/new-sdk-app`, that creates and sets up a new Claude Agent SDK application in TypeScript or Python. It accepts one optional argument, `[project-name]`. The command is a set of written instructions to Claude, and its early steps are about gathering information.

Documentation comes first. Claude is told to fetch the official pages with the WebFetch tool so that its guidance is accurate and up to date. It begins with the overview at https://docs.claude.com/en/api/agent-sdk/overview, and then reads the reference that matches the user's language: https://docs.claude.com/en/api/agent-sdk/typescript or https://docs.claude.com/en/api/agent-sdk/python. Relevant guides follow, such as Streaming vs Single Mode, Permissions, Custom Tools, MCP integration, Subagents and Sessions.

The second kind of information comes from the user. The command lists five topics in a fixed order: language, project name, agent type, starting point and tooling choice. Claude is to raise them one at a time and wait for each answer, on the grounds that a single question is easier for the user to respond to. Anything already supplied through arguments is skipped.

The third kind is the current package version. Before any installation, Claude is instructed to find the latest SDK release with WebSearch, with WebFetch, or on the npm or PyPI package page. It must tell the user which version it is installing, always choose the latest stable versions, and confirm the installed version once installation finishes.